Caching the prompt of the advisor model is opt-in on the Claude API. The advisor is the higher-intelligence model that an executor consults through the beta advisor tool (`advisor_20260301`), and its prompt is not cached unless the tool definition asks for it. The request is made with a value shaped like a cache breakpoint, `{"type": "ephemeral", "ttl": "5m"}`, placed under the definition's optional `caching` field.